**Does session-creation code need rewriting for a self-hosted environment?**

Not for memory. Take an application that creates Claude Managed Agents sessions (beta) with three memory stores on a cloud environment and later points them at a self-hosted one. Responsibility for the files shifts: the worker you run, rather than Anthropic's infrastructure, now downloads the stores into the sandbox and syncs back whatever the agent changes. The attachment step stays as it was, with the same ceiling of 8 stores per session, and the three stores remain entries in `resources`, which C# and Go call `Resources`.